A cinema chain is switching ticketing vendors over a long weekend. The agent that adjusts showtime listings every three hours should sit still until Tuesday, and one round of it is halfway done right now.

For a scheduled deployment in Claude Managed Agents (beta), which creates an agent session at each cron firing, the temporary stop is pause. Archive also stops the schedule, but it is terminal and leaves the deployment unmodifiable, so it can't be switched back on.

```python
client.beta.deployments.pause(deployment.id)
# on Tuesday
client.beta.deployments.unpause(deployment.id)
```

The Python SDK adds the `managed-agents-2026-04-01` header itself.

Pausing affects only scheduled triggers that are still to come. The session already in progress keeps running, so it may still touch listings after the pause call returns. Manual runs also remain permitted while paused. On Tuesday the schedule resumes from its next occurrence, and the weekend's skipped triggers are not backfilled.